Hana handed a refactoring job to Claude Code at claude.ai/code, went to a meeting, and came back to find that Claude had finished. Before reading the chat history she wants to know how big the edit was and see the modified lines themselves.

In a Claude Code cloud session, the **Changes** card answers the first question. It sits in the panel beside the chat. Once Claude has pushed its work to a branch, the card reports how many lines were added and removed across the session, in a form such as `+42 -18`, meaning 42 lines added and 18 removed. The counts are clickable: a click on them opens the diff view, where Hana can read the changes and leave comments on specific lines.